# Zoom meeting, host and sign-in reports and their scopes

Three Zoom report endpoints have scope names built on the word "user", according to the granular OAuth scopes reference, `granular-scopes.md`, in the partner-built Zoom plugin for Claude in anthropics/knowledge-work-plugins. The `:master` forms appear below, and each also exists with `:admin`. The easiest one to get wrong is "Get meeting reports": the tempting `report:read:meeting` is reserved in the table for meeting detail reports, and the correct resource is `user`.

```
Get active or inactive host reports     report:read:list_users:master
Get sign In / sign out activity report  report:read:user_activities:master
Get meeting reports                     report:read:user:master
```